**The JSON from Claude is valid, so why are my users complaining?**

*My web app generates AWS EventBridge rules through the Claude API. The JSON is correct, and I assumed that was all that mattered.*

Correct JSON can still be awkward to use. The Claude Academy course "Building with the Claude API" uses this same kind of app to show what a default response might look like:

````markdown
```json
{
  "source": ["aws.ec2"],
  "detail-type": ["EC2 Instance State-change Notification"],
  "detail": {
    "state": ["running"]
  }
}
```

This rule captures EC2 instance state changes when instances start running.
````

The rule is right, but it sits inside a markdown code block and has an explanatory sentence after it. Your users expect to click generate and copy the result immediately. With this output they can't copy the entire response and have to select just the JSON portion by hand.